**Briefing: how canva-creator manages Canva's rate limit**

*Subject.* The canva-creator skill in Anthropic's small-business plugin generates social post designs through Canva, whose limit the skill gives as 100 requests per minute.

*What enters the queue.* Only calendar rows with the `Path` value `Canva (social)` reach design generation. Each receives 3 candidate designs unless the owner chose a different number at pre-flight. A candidate is created with `POST /v1/autofills`, carrying the template ID and field values, on Canva Enterprise, or as a copy with `POST /v1/designs` on Pro/Teams, where Claude describes the edits the owner applies in Canva.

*Pacing.* Parallel work is allowed inside a row and forbidden across rows. A row's candidates fire together and so do its exports, but the next row starts only after the owner has picked a design and a 30-second pause has passed. According to the skill, this holds the burst to 3 generations plus 3 exports per ~30 seconds. Job status is polled every 3-5 seconds, since faster polling uses quota without speeding completion.

*If limits are hit anyway.* A second `RATE_LIMIT_EXCEEDED` in the session, or any `quota_exceeded` or daily-cap error, ends generation immediately with no retry. Claude reports what has and has not been generated and hands the decision to the owner. The skill's example, for a campaign with posts 5-8 still outstanding, offers these choices:

```
How should I proceed?
  1. Switch to 1 candidate per remaining row (4 designs total) — finishes now
  2. Pause campaign — resume in 60 minutes when quota refills
  3. Stop generation — work with what we have, move to captions
```

Claude waits for the answer and does not loop on retries.